**Step 1 of a large code migration: the three foundations**

Anthropic's article "How Anthropic runs large-scale code migrations with Claude Code" (July 16, 2026) lays out a six-step process for porting a production codebase to a new language with AI agents. Its first step produces three artifacts. The rulebook tells agents how to translate the code. The dependency map sets the order of the implementation workstreams. The gap inventory lists the places where code has to be refactored because plain translation will not do.

Sequence matters between two of them. The gap inventory is defined by whatever the rulebook's defaults fail to cover, so the rulebook is written first, and a joint audit tests the pair together.

What the rulebook looks like depends on early architectural decisions, chiefly whether the new code keeps the old structure. Jarred Sumner kept it when moving Bun from Zig to Rust, and a rulebook of that kind is mostly lookup tables mapping types and idioms between languages, with pointers to the gap inventory for harder components. Mike Krieger redesigned his Python codebase as he ported it to TypeScript, and in that case the rulebook is a design document.

The dependency map shows which files to migrate first and which belong in one batch. Explicit manifests make this easy in some languages and codebases, but legacy code and many popular languages, including C/C++ and Python, require the dependencies to be discovered. Claude Code can deploy agents to write and run a deterministic script that produces the map. The prompt in Anthropic's Migration starter kit does this with a workflow that creates a review-and-fix loop; the kit is a generalized template, and neither port ran on it.

Both engineers wrote gap inventory files to capture implicit knowledge. Sumner did so up front, while Krieger audited after translating. A team may need both.